**Q: Is the compliance review in Claude for Financial Advisors simply pass or fail?**

A: No, there are three verdicts. The SEC compliance checklist in Anthropic's Claude for Financial Advisors plugin (July 2026 snapshot) defines Fail, Flag and Note. Fail means the content violates a general prohibition or a specific rule requirement as written and must be fixed before sending. Flag marks a likely problem, or one that turns on context the review doesn't have, which a disclosure, qualifier or rewording may resolve; the fix is to be shown. Note means the content is acceptable as written but worth the reviewer seeing, with a best-practice improvement available.